Three developers at different companies have each drafted pieces of the same change to the Model Context Protocol (MCP), and they keep trading edits in private messages. They want a recognized home for pushing that change forward together.

An MCP Working Group (WG) is the structure for this. SEP-1302, a Final, Standards Track MCP proposal created on 2025-08-05, sets the goal of a Working Group as facilitating community collaboration on one of three things: a specific SEP (an MCP proposal), a themed series of SEPs, or an officially endorsed Project. The developers' shared draft fits the first case. An Interest Group, by contrast, gathers problems through discussion and does not center on a deliverable.

SEP-1302 is kept as a historical record of the design as accepted, so the developers should check the current MCP specification and its changelog for authoritative requirements.